Keeping sign-in tokens out of reach of an agent's work can be done with a placeholder and a proxy. The agent's machine holds only a stand-in for the credential, while a proxy located outside that machine supplies the true value at the moment a request is made, so the token never enters the agent's machine. Anthropic uses this arrangement for connected apps in Claude Duet, taking it from the design of Claude Managed Agents.